The objections framework in the memo template of subpoena-triage, a skill in Anthropic's claude-for-legal litigation-legal plugin, is a five-column table. It has rows for relevance, burden, privilege, duplicative and other objections. The header and privilege row read:

```markdown
| Objection | Legal basis | Applies to | Strength | SME verified? |
|---|---|---|---|---|
| Privilege | A/C, WP | [all producing docs] | strong (always) | [ ] |
```

A/C and WP mean attorney-client and work product. Before any row is asserted in writing, it needs `[SME VERIFY]`, a check of jurisdiction, rule currency and waiver risk.